**Recording who a memory store belongs to**

A developer who wants to note which end user owns a memory store can save that as a key-value pair on the store itself. Such pairs are strings kept for the application's bookkeeping, and they stay out of the agent's view. They do not work as a filter when listing, so plan lookups without relying on one. On a Claude API memory store (a named container for agent memories, created through a beta endpoint), these optional pairs go in `metadata`.